Plugin stacking in Claude Cowork, the practice of layering several plugins in the same session, changes what a product manager (PM) on Anthropic's product team does, by Anthropic's account. With the productivity, data, sales and product plugins layered, Claude pulls usage numbers, surfaces customer feedback and drafts the product requirements document (PRD). The guide "How teams at Anthropic use Claude Cowork" states the effect in one sentence: "The PM's job shifts from gathering to deciding."